**Q: I assumed I could unlink a customer tonight and let their other org approve whenever someone gets around to it. Will requests keep working in between? This is Linked billing on Claude Platform OAuth.**

Requests that bill the customer won't keep working. They're refused from the moment you unlink until you exchange the code from an approval for the other Claude organization. An overnight gap means a night of refusals for anything billed to that customer.

To keep the window short, line up the approver first. Begin the move only once a person holding the Admin or Billing role in the other organization is ready to approve. Claude Platform OAuth is a beta service, so this behavior can change.